With no real session behind `claude plugin test`, a Claude Code mod's reads of session data get their answers from stubs passed to `on`. A string such as `() => ({ value: 'abc123' })` serves `$.session.id`, and an empty array, `() => ({ value: [] })`, serves `$.agent.list`. Conversation messages take the form `() => ({ value: [{ role: 'assistant', text: '...', toolUses: [] }] })` for `$.session.messages`. Text plus a cursor, `() => ({ value: { text: '...', cursor: 0 } })`, answers `$.prompt.read`.